**We still have three older models in rotation: Opus 4.6, Opus 4.5 and Sonnet 4.6. Do I need to track effort support on each cloud separately for each one?**

One row covers all three. Claude Opus 4.6, Claude Opus 4.5 and Claude Sonnet 4.6 share the same cloud availability for effort, the parameter that sets how many tokens Claude spends responding.

All three are missing from two lists: the Messages API on Amazon Bedrock, and Microsoft Foundry (hosted on Azure). They are present in every other Messages API and Managed Agents list, including Managed Agents on Amazon Bedrock and the Messages API on Amazon Bedrock (bedrock-runtime).

One difference matters outside effort availability: Claude Opus 4.5 is deprecated on Anthropic-operated platforms, and partner-operated platforms set their own retirement schedules.